**Whose account is this key, and how big is the workspace?**

An IT administrator, Kofi, has been handed a Linear API key and wants to confirm whose account it belongs to, then count the people in the workspace.

The linear-api skill reference in Anthropic's claude-tag-plugins repository names `viewer` as the authenticated user in the Linear GraphQL API. Its fields include `id`, `name`, `displayName`, `email`, `admin`, `isMe`, `teams`, `assignedIssues` and `createdIssues`. The workspace itself is `organization`, with fields such as `urlKey`, `subscription`, `userCount`, `createdIssueCount`, `templates` and `integrations`.

```graphql
{ viewer { id name email admin } organization { name urlKey userCount createdIssueCount } }
```

For the actual list of workspace members, Kofi uses `users(filter, first, includeDisabled)`. The authenticated user's own preferences and notification settings are held separately, under `userSettings`.